**Q: I gave Claude two tools through the API. Do I have to switch something on before it can use both in one reply?**

No. On the Claude API, parallel tool use is on by default. Parallel tool use means that a single assistant turn can contain several `tool_use` blocks, and each block is a request for your code to run one tool. The behavior stays active unless you set `disable_parallel_tool_use`.

Being allowed to call several tools doesn't force Claude to do it, and a model may still call them one at a time on some prompts. As an example of the default at work, the Claude Cookbook's recorded run with `claude-sonnet-5-5` returned calls to `get_weather` and `get_time` in the same turn, and the request had no setting to enable that. Write your client so it expects one or several `tool_use` blocks per turn.